A repository bot pastes `AGENTS.md`, which outside contributors can edit, into its prompt. Its users wouldn't expect Claude to trust that file, so on the Claude API the text belongs in a `tool_result`, and your code can write the call.

Declare a file-reading tool on the first request, or add it later in a system message, and answer Claude's own calls to it. Once the next user message is in place, append a `tool_use` turn, immediately followed by the result with the matching ID:

```json
[
  { "role": "user", "content": "Run the tests again." },
  {
    "role": "assistant",
    "content": [
      { "type": "tool_use", "id": "toolu_app_agents_md_1", "name": "read_file", "input": { "path": "AGENTS.md" } }
    ]
  },
  {
    "role": "user",
    "content": [
      { "type": "tool_result", "tool_use_id": "toolu_app_agents_md_1", "content": "The file's text" }
    ]
  }
]
```

Claude then answers. Keep both messages, since edits can invalidate later thinking on models with preserved thinking. Each new file version gets another pair with a fresh `id`.